**The Enable Claude Tag setting**

Enable Claude Tag is the switch that turns Claude on or off in a scope, meaning a Slack channel, a workspace, or the whole organization. It is found in the admin settings at `claude.ai/admin-settings/claude-tag`. The switch carries a different name on the **Slack** page, which covers the entire organization: there it is labeled **Respond in all channels** or **Respond in channels**.